**Handoff note: connecting a Claude insurance chatbot to the real pricing system**

To the engineer taking over pricing: every customer is currently quoted the same premium, and that is expected. The prototype follows Anthropic's Python customer support example, in which `config.py` holds the model name, the `TOOLS` list of tool definitions and a placeholder function:

```python
import time

MODEL = "claude-opus-5-6"

def get_quote(make, model, year, mileage, driver_age):
    """Returns the premium per month in USD"""
    time.sleep(1)
    return 100
```

The one-second pause and the fixed 100 USD stand in for a call to an HTTP endpoint or a database.

**Where the change belongs.** Edit the function body. This is client-side tool use, so the definition in `TOOLS` never calculates anything. It tells our application that a tool should run with the arguments Claude chose, and our code does the work.

**What to preserve on the way in.** The definition requires `make` and `model` as strings, and `year`, `mileage` and `driver_age` as integers. The dispatcher unpacks Claude's `input` arguments as keywords, so the Python parameter names have to match those five:

```python
def handle_tool_use(self, func_name, func_params):
    if func_name == "get_quote":
        premium = get_quote(**func_params)
        return f"Quote generated: ${premium:.2f} per month"

    raise Exception("An unexpected tool was used")
```

**What to preserve on the way out.** Return a monthly number. The tool's description reads "Calculate the insurance quote based on user input. Returned value is per month premium.", and the dispatcher formats the value to two decimals followed by "per month".

**If a second tool is added.** It needs its own branch in `handle_tool_use`, because any name other than `get_quote` raises the exception shown above.